Session viewer is the Claude Managed Agents feature for inspecting a session. It answers two questions about an agent: what did it do, and what did it use? The feature consists of a viewer located in the Claude Console together with usage totals, and those totals are reported per session.